**Which models can I count tokens for on the Claude API?**

*New to this. I call the Claude API directly. Is checking a prompt's token length before sending limited to certain models?*

No model restriction applies there: on the Claude API, token counting is available through the Messages API for all models. Token counting returns an estimate of a request's input tokens, and it counts under the tokenizer of the `model` you pass, so name the one you plan to use. With the Python SDK and Claude Opus 5.6:

```python
import anthropic

client = anthropic.Anthropic()

response = client.messages.count_tokens(
    model="claude-opus-5-6",
    messages=[{"role": "user", "content": "Can you write a formal proof?"}],
)

print(response.json())
```

The JSON output contains an `input_tokens` field holding the count.